Alma, the AI nutrition coach in the Claude marketplace, can be connected to Claude. Its listing says that once the connection is made, "your full nutrition context comes with you." Four kinds of information are named as part of that context: the meals the user has logged, nutrient gaps, trends in the user's Alma Score, and coaching history.